A wine subscription service runs a nightly export that copies its Claude Platform on AWS configuration into a Git repository. The developer expected the export to contain the keys that sign outgoing callbacks and the tokens stored for its agents, yet those values are missing from every file, and widening the export role's AWS IAM permissions changed nothing.

Both kinds of secret are write-only on Claude Platform on AWS. The `GetWebhook` action, which authorizes `GET /v1/webhooks/{id}`, yields the webhook's metadata and leaves out its signing secret. Vaults hold credentials, and reading a credential is authorized by `GetVault`, which never returns a credential's secret fields. The export can keep using `aws-external-anthropic:GetWebhook` and `aws-external-anthropic:GetVault` to record metadata, but neither action will hand back the secret values.